One dashboard tile at a regional newspaper shows average Claude API response time, and editors say it bears no resemblance to their day. The tile mixes two things: headline suggestions that editors request while writing, and a job that tags the photo archive's captions every night.

When an application has more than one kind of traffic, such as an interactive path and a nightly job, one blended latency number misleads. Each kind should be profiled, ranked and reported separately.

For the newsroom that means two profiles of where the time goes, two ranked lists of candidate changes, and two sets of results. Streaming, for example, can appear on the headline list because editors watch the text arrive, while the unwatched nightly job has no use for it. An application with a single kind of traffic needs no such split.